If Claude Code's colors clash with your terminal, two separate things are involved. The terminal's color scheme belongs to the terminal application, and Claude Code does not control it, so a change to that scheme has to be made in the terminal application. What you can change from within Claude Code is its theme, picked to suit the terminal. Run the `/theme` command, or open `/config` and use its theme picker.